Listing memories with `GET /v1/memory_stores/{memory_store_id}/memories` in Claude Managed Agents works the same way under `managed-agents-2026-04-01` and under `agent-memory-2026-07-22`. Memories are the text documents, each addressed by a path, inside a beta memory store. With either beta header, results arrive in a stable order that the server defines, and `path_prefix` and `depth` apply identically. Send one header only: combining the two on a memory store request returns a `400` error. On Amazon Bedrock, the one to send is `managed-agents-2026-04-01`.